**Running `--cloud` from my shell tells me exactly why cloud sessions aren't available, yet `/web-setup` inside Claude Code gives a vaguer error. Why the mismatch?**

The wording depends on where you ask. Inside a Claude Code session, a command that needs cloud sessions, such as `/teleport` or `/web-setup`, reports a policy-loading problem with the `Couldn't verify` message, even where your shell would print a `Cloud sessions aren't available:` message naming the cause. The in-session version has its own second sentence:

```text
Couldn't verify your organization's policy for cloud sessions. Check your network connection, then restart Claude Code and try again.
```

Both messages mean Claude Code couldn't load your organization's cloud-session policy. For the in-session form, check your connection, restart Claude Code, and run the command again.